**Is there a telemetry event for when Claude taps around in the iOS Simulator from Claude Desktop?**

Yes. Claude Code's OpenTelemetry export includes an event named `claude_code.host.mobile_simulator.action`, whose `event.name` attribute is `"host.mobile_simulator.action"`. Each one records an action that the iOS Simulator tools built into Claude Desktop handled, for example a tap that Claude asked for. You need Claude Code v2.1.213 or later to receive it.

Don't treat the event as a complete list of simulator tool calls. Some calls never produce it, including those that Claude Code rejects, so a count of these events can be lower than the number of calls Claude attempted.